**Q: We're about to start building a Claude Tag data agent. What should we settle early so we don't regret it, and how do we know skill updates reach it?**

Anthropic's data team gave three pieces of advice in its August 13, 2026 article. Decide what the service account can read before writing any agent code, because widening access later is much easier than clawing it back. Log the structured telemetry event on the very first question, since you will not retroactively instrument month-old conversations. For distributing skills, the markdown instruction files Claude reads, pick mounted-repo or skills-over-MCP and verify freshness end-to-end: change a skill file and confirm that Claude Tag picks it up within your SLA.